A data engineer plans to swap her own sample hotels into a travel demo and needs to know which files affect which screen, especially the "rooms left" count that travelers see.

The ACME Travel example in Anthropic's anthropics/commerce-agents repository loads fixtures, JSON files in its `data/` folder, in three groups:

- Storefront: `catalog.json`, `users.json`, `orders.json`, `policies.json` and `memory-seed.json`
- Merchant portal: `merchant_metrics.json`, `merchant_campaigns.json` and `merchant_messages.json`
- Both: `merchant_occupancy.json`

The last file is the one to handle carefully. Despite its `merchant_` prefix, `merchant_occupancy.json` supplies the portal's occupancy calendar and also the storefront's remaining-rooms count. An edit there reaches both the supplier's view and the traveler's view. She does not need to prepare images to match the existing data, since the catalog has no photos.